# Tracing where inference runs: three Python calls on Claude Platform on AWS

An inference geography is the area in which a model processes a request. Claude Platform on AWS has two. US keeps inference inside US data centers and carries a 1.1x pricing multiplier. Global lets inference route to any Anthropic-operated data center worldwide at standard pricing.

Suppose a workspace is bound to the AWS region `us-west-2` and a Python SDK client makes three calls over time.

```python
from anthropic import AnthropicAWS

client = AnthropicAWS()
messages = [{"role": "user", "content": "Name three prime numbers."}]

# Call with an explicit geography
pinned = client.messages.create(
    model="claude-opus-5-6",
    max_tokens=1024,
    inference_geo="us",
    messages=messages,
)

# Call without one
unpinned = client.messages.create(
    model="claude-opus-5-6",
    max_tokens=1024,
    messages=messages,
)
```

**Call 1: `pinned`.** The request sets `inference_geo="us"`, so inference stays in US data centers at 1.1x.

**Call 2: `unpinned`, with no workspace default.** The request resolves to `global`. The `us-west-2` binding has no effect here. A workspace's region selects the gateway endpoint and scopes AWS-side resources (IAM, CloudTrail, billing), and it does not fix where the model runs.

**Call 3: `unpinned`, after the workspace gets a `default_inference_geo`.** The same code now uses the configured default. This setting and `allowed_inference_geos` are the workspace-level geography controls, and Claude Platform on AWS offers both.

One model condition applies to the first call. The `inference_geo` parameter works on Claude 4.6 and later models, which includes Claude Opus 5.6. Sending it to an earlier model produces a 400 error.